**Refilling the WebSearch limit in Claude Code sessions**

A non-interactive Claude Code session does not refill its WebSearch limit by default, because its refill rate is `0`. An interactive terminal session, by contrast, refills at `100` calls per hour. On Claude Code v2.1.290 or later, that rate is controlled by `CLAUDE_CODE_WEB_SEARCH_REFILLS_PER_HOUR`. To turn refill on for a non-interactive run, export a number of calls per hour before launching:

```bash
export CLAUDE_CODE_WEB_SEARCH_REFILLS_PER_HOUR="100"
```

A value written in anything but plain digits counts as unset, so the session's default rate applies.